**An agent that isn't in the saved list**

While reviewing a nightly run, a data engineer at a weather service sees a thread handled by an agent that she never saved. Her join on agent ID fails because the record has no ID at all.

Managed Agents (beta, Claude API) represents this case with `type: "inline"` on a session thread's `agent` field. An inline agent has no Agent resource, so it has no `id` or `version`. It is defined inline, either in a workflow run's plan or when a session thread is spawned, and it is not saved.

She can still label the row. The `name` field holds the name that the agent's definition gave, or one that the server assigned. The `execution_identity` field is the session's execution principal. Her pipeline should skip the ID join when `agent.type` is `"inline"` and display `agent.name` instead.